**Returning a JPEG from a client tool to Claude**

A weather tool that yields both a temperature and a JPEG can return the two together through the Claude API. Make the result's `content` a list, put the temperature in a `text` block, and add the base64-encoded picture as an `image` block. For custom tools, a plain-text file travels the same way as `{"type": "document", "source": {"type": "text", "media_type": "text/plain", "data": "15 degrees"}}`. All of these blocks nest inside the `tool_result`.

```json
{
  "type": "tool_result",
  "tool_use_id": "toolu_01A09q90qw90lq917835lq9",
  "content": [
    { "type": "text", "text": "15 degrees" },
    {
      "type": "image",
      "source": { "type": "base64", "media_type": "image/jpeg", "data": "/9j/4AAQSkZJRg..." }
    }
  ]
}
```